`resources` is the optional field of `ServerCapabilities`, in the Model Context Protocol (MCP) 2026-07-28 schema, that is present if a server offers any resources to read. The baseline declaration is `{ "resources": {} }`. Two optional booleans refine it. `subscribe` says whether the server supports subscribing to resource updates, meaning updates to individual resources. `listChanged` says whether the server supports notifications for changes to the resource list.

```ts
resources?: { subscribe?: boolean; listChanged?: boolean };
```